**Pattern: tearing down an integration test for Claude Managed Agents in Ruby**

An integration test that creates a throwaway environment and runs one session in it should record what happened and then remove what it created. With the Ruby SDK's beta Managed Agents calls, the teardown below collects first and deletes afterwards.

```ruby
def teardown(client, session, environment)
  client.beta.sessions.events.list(session.id).auto_paging_each do |event|
    puts "#{event.type}: #{event.id}"
  end

  files = client.beta.files.list(scope_id: session.id, betas: ["managed-agents-2026-04-01"])
  files.data.each_with_index do |entry, i|
    content = client.beta.files.download(entry.id)
    File.binwrite("artifact-#{i}", content.read)
  end

  client.beta.sessions.delete(session.id)
  client.beta.environments.delete(environment.id)
end
```

The first block polls the session's events. `events.list` takes the session ID, and `auto_paging_each` handles paging, so the test log gets one line per event showing its `type` and `id`.

Next come the session's files. `scope_id` is the session ID, a value such as `"sesn_abc123"`, and the list call names the `managed-agents-2026-04-01` beta. Each file is fetched with `files.download`, and `File.binwrite` saves what `content.read` returns.

Order matters in the last two lines. An environment can be deleted only when no sessions reference it, so the session goes first, through its own `sessions.delete` call.

Drop the final line if the suite shares one environment among many tests, since other sessions may still reference it. When such an environment is retired, `client.beta.environments.archive(environment.id)` makes it read-only while its existing sessions carry on.